A Go program calling the Claude API may want one header value on all its requests and a different value on an occasional call. With the Anthropic Go SDK, the shared value goes on the client and the exception goes on the call, and the per-request value wins when the header names match. Both placements use `option.WithHeader`: `anthropic.NewClient(option.WithHeader("X-Some-Header", "custom_header_info"))` establishes the default, and a second `option.WithHeader("X-Some-Header", ...)` supplied to a method such as `client.Messages.New` replaces it there.